StudyFetch, the education company behind the Claude-powered AI tutor Spark.E, adopted new Claude releases and features quickly. Anthropic's case study says implementation typically happened within 48 hours of release. The case study describes this as an agile approach to innovation and credits it with helping StudyFetch maintain its competitive edge in AI-powered education.